Why did a session keep its old spending limit after the recurring schedule behind it was edited? In Claude Managed Agents (beta), a session takes its settings from the scheduled deployment at start, so an edit reaches only the runs that begin afterward. To alter the cap of work already underway, go to that session directly. The same timing holds for turning async tools on or off; the deployment fields involved are `budget` and `async_tools`.